**Sorbet rejects `.new(type: "text")` on a beta Managed Agents text block since I moved to Anthropic's Ruby SDK v2. Strings used to be fine. What changed?**

The field is now a `Symbol`. Ruby SDK v2 (Claude API version 2026-10-21) removes the enum modules for required one-value fields, and their `Type::OrSymbol` and `Type::TaggedSymbol` aliases went with them. `OrSymbol` was what permitted a `String`. Either pass `:text` or omit the keyword, which has a default:

```ruby
Anthropic::Beta::Sessions::BetaManagedAgentsTextBlock.new(text: "Hello Claude!")
```

RBS users see a matching change. Each affected class no longer has its `type_` alias, and the field is typed as the literal itself, such as `:text`.